A genomics analyst on a Team plan reports that Claude can run shell commands on her SSH server but can't run Claude Science code there.

Her Owner should look at the **Members' computers** setting in **Organization settings > Claude Science**. Over SSH, Claude Science code needs it on, while shell commands, which run with no sandbox, work without it.

Two other settings matter for SSH on Team and Enterprise plans. Claude Code's **Desktop** setting has to be left on. **Computer access**, in **Organization settings > Capabilities**, has to stay on so that members can use **Add compute** for chats and reach their SSH machines from the web or a phone.

If the Owner wants members connecting only to certain servers, the organization can restrict which hosts they can connect to.